A fresh `docker-compose.yml` needs your `volumes:` edit again, and a fresh Compose directory needs the token-signing key, whenever a Docker Compose deployment of self-hosted Claude Managed Agents with agent identity is upgraded. Handle the key first and the file edit second. The key that signs agent tokens is kept in the `agent-identity` directory, so copy that whole directory using `cp -a`, and add `sudo` where root is the owner.